**Q: Honestly, I'm tired of approving every single edit Claude Code makes after I've already agreed on the plan. Is there a way to let it run?**

Yes, that is auto mode. As Claude Academy's AI-native SDLC playbook describes it, you still iterate on the plan and approve it, and then Claude applies each change without prompting you per edit. Your role moves from watching the agent edit and reviewing its actions to reviewing artifacts after longer autonomous sessions. Combined with worktrees, Claude Code auto mode also enables parallel work for individuals and across the team. The playbook expects it to become the default for routine work as guardrails mature, such as hooks that block unsafe actions and a test suite Claude can run.